**Temporarily loading a relative-path plugin from a git marketplace**

Your project's settings enable a plugin, you have added its git marketplace to Claude Code, and that marketplace's `marketplace.json` points to the plugin with a relative path like `./plugins/formatter`. In this situation the plugin can be used without installing it. Inside a session, run `/reload-plugins`, and the plugin loads for that session alone. For a single non-interactive run started with `-p`, set `CLAUDE_CODE_SYNC_PLUGIN_INSTALL=1` instead.